A city transit help agent has route-lookup functions, standing rules, retrieved service notices and a growing chat. Its developer wants each part saved separately and needs to know where the markers go and how many are allowed.

Prompt caching in the Claude Messages API offers four breakpoints, and this layout uses all of them. A breakpoint is a `cache_control` marker that ends a cached segment:

1. Last tool definition: the tools cache.
2. Static system instructions: the reusable instructions cache.
3. Knowledge base documents: the RAG context cache.
4. Final user message: the conversation history cache.

```python
mark = {"type": "ephemeral"}
tools[-1]["cache_control"] = mark
response = client.messages.create(
    model="claude-opus-5-6",
    max_tokens=1024,
    tools=tools,
    system=[
        {"type": "text", "text": RULES, "cache_control": mark},
        {"type": "text", "text": NOTICES, "cache_control": mark},
    ],
    messages=history + [{"role": "user", "content": [
        {"type": "text", "text": question, "cache_control": mark},
    ]}],
)
```

In this Python SDK request no breakpoint is left over for a fifth segment.